Taking a Slack channel out of Claude Tag cannot be undone for the data it deletes, although Slack's own channel and messages stay as they were. Deletion happens in two stages. Stored settings and Bundle Targets go immediately, while sessions with their transcripts, memory, routines and artifacts published from the channel follow in the background. The Claude API operation that does this is the beta Remove Slack Channel endpoint, DELETE `/v1/organizations/claude_tag/slack_channels/{id}`.